Speculative prompt caching, the Claude API pattern of sending a one-token request to warm the prompt cache while a user types, works best under two conditions. The context should be large, meaning more than 1000 tokens, and it should be reused across queries. The Claude Cookbook's example fits both: SQLite's b-tree implementation, the files `btree.h` and `btree.c` at roughly 150k tokens, which a user wants to ask questions about, such as the purpose of the `BtShared` structure.